Two teams at a game studio happen to choose the same title for their add-ons. When Jonas publishes his, the request is rejected with HTTP 409, and he wants his script to report what it collided with.

The Claude API's Plugins error `plugin_name_taken` means that the marketplace already holds this name. Its details have the type `PluginNameTakenErrorDetails`:

```
error_code: "plugin_name_taken"
plugin_id: optional string or null
```

The `plugin_id` field identifies the Plugin that holds the name, and it can be absent. Jonas's script must therefore cope with both outcomes: print the ID when it is there, and still report the conflict when the field is missing or null. He also checks `error_code` as well as the status, because the Plugins error `scan_pending` uses HTTP 409 too and has a different meaning.